When a Claude API agent steps through small result pages or fetches records one ID at a time, a heavy task stretches over many model calls. Enlarging the page size, or letting the tool take multiple IDs together, shortens that sequence. Larger tool results also give the model more to read and fill the context faster, so size them with that in mind. The tradeoff defines the lever of returning more per call.